`connector` and `all_connectors` grants in the `anthropic_rbac_role_permissions` data source, part of the public-beta Anthropic Terraform provider, accept three groups of `action` values. One group is the tool-access actions, `use` and `always_allow`. Another is the scope action, `grant`. The third is the authentication-method actions, `interactive` and `managed`. A grant of either kind carries an action from one of these groups.